**Bash tool calls always carry a `command`, don't they? I was going to read `block.input["command"]` directly in my port of Anthropic's orchestration mode example.**

A call can be a restart request instead, so the Python version of this Claude API example checks both inputs of the `bash_20250124` tool:

```python
def handle_bash_block(block) -> tuple[str, bool]:
    if block.input.get("restart") is True:
        return "Shell restarted.", False
    command = block.input.get("command")
    if not isinstance(command, str) or not command:
        return "bash error: no command was provided.", True
    return run_bash(command)
```

A restart returns a message with the error flag False. A `command` that is missing, empty or not a string returns an error. Anything else goes to `run_bash`, which executes it locally without a sandbox. Each call gets a fresh subshell, so production code needs a long-lived shell for `restart` to behave as documented.